**Q: Is it true the "Bottom line" in a claude-for-legal vendor review memo counts legal problems and business problems separately?**

Yes. In the memo template of Anthropic's vendor-agreement-review skill (claude-for-legal repository), the Bottom line opens with two sentences on whether the agreement can be signed and what has to change first. Two separate tallies by severity color follow, one for legal risk and one for business friction, and then the name of the person whose approval is needed:

```markdown
## Bottom line

[Two sentences. Can we sign this? What has to change first?]

**Issues (legal risk):** [N]🔴 [N]🟠 [N]🟡 [N]🟢
**Issues (business friction):** [N]🔴 [N]🟠 [N]🟡 [N]🟢

**Approval needed from:** [name]
```